`expense-benchmark`, a skill in the Radix Underwriting plugin for Claude, benchmarks a Radix deal's operating expenses against its 10 closest comparable deals. Those comparables come from the same account as the deal being examined. Matching uses year built, building type, asset class and quality, and then market and size.